Beatriz maintains an assistant for a bike-share operator. When the station lookup breaks, her `try`/`except` never fires, and the failure text gets passed along as if it were a good answer.

In a Python client for the Model Context Protocol (MCP), using Python MCP SDK 2.4.0 or higher, a failing tool returns a result rather than raising an exception. She needs to check `result.is_error` after `call_tool`. The client in the "Build an MCP client" tutorial forwards the flag to Claude:

```python
{
    "type": "tool_result",
    "tool_use_id": tool_use.id,
    "content": tool_result_content(result),
    "is_error": bool(result.is_error),
}
```

Here `tool_result_content` is that client's own function for the result's content. Her exception handler still matters: `call_tool` raises `MCPError` when the call doesn't go through, for example because the server rejects it or the connection closes.